**Structured flags in `ant` take two syntaxes**

A structured flag, such as `--model` on the beta command `beta:agents create`, carries an object rather than a single value. The `ant` CLI for the Claude API accepts it as strict JSON or as relaxed YAML, where keys go unquoted. Scalar fields need neither syntax; they map directly to a flag like `--name "My Agent"`.

```sh
ant beta:agents create --name "My Agent" --model '{id: claude-sonnet-5-6}'
ant beta:agents create --name "My Agent" --model '{"id": "claude-sonnet-5-6"}'
```